**Q: Do I have to tell Claude's Instrument Data to Allotrope skill which instrument a file came from? And what does the parsing?**

The skill auto-detects the instrument type, so identifying the instrument is part of what it does while converting raw lab files into Allotrope Simple Model (ASM) JSON or flattened 2D CSVs. For parsing, it relies on the allotropy library when applicable. That library was authored by Benchling. Keep the qualifier in mind: allotropy is used in the cases where it applies, so you shouldn't assume that every file you hand to the `instrument-data-to-allotrope` skill is parsed with it.